**`--defer-shutdown-max-min <n>` on Claude Code self-hosted runners**

`--defer-shutdown-max-min <n>` is a flag for the runner in a Claude Code self-hosted environment, the process that runs cloud sessions inside your own network. When you restart a runner started with this flag, it goes on serving the sessions it holds for up to `n` minutes. Without the flag, the first signal starts the drain, the graceful shutdown that ends those sessions. The flag needs Claude Code v2.1.238 or later, and self-hosted environments are in public beta on Team and Enterprise plans.

```yaml
command:
  - self-hosted-runner
  - --environment-secret-file
  - /run/secrets/environment-secret
  - --defer-shutdown-max-min
  - "10"
```